**The short Operations page in morning-plant-pulse**

Claude for Manufacturing is a plugin in the anthropics/claude-plugins-official repository, published as a reference implementation that is not actively maintained. Its morning-plant-pulse skill produces a short Operations page, and the instructions for that page are loaded at step 3.4 of the skill. A script, `scripts/render_short.py`, renders the page from the compute engine's output in the same run. The skill tells Claude to run the script and report the result, and not to write the page itself.

The short page is a second page and does not replace anything. The Operations Command Center dashboard stays as it is: one per site, updated in place, trend panel included. The short page is one HTML file per production day, named `operations-short-<site>-<day>.html` and written beside the figures. It never tells anyone to save over the full page.

Nine parts appear on it, in a fixed order:

1. Header
2. Safety
3. Freshness line
4. Today's decisions
5. Exceptions, covering the whole data window with one card each
6. Day / Week / Month
7. What this report can't show yet, with exactly three items
8. Data problems
9. Footer

The header gives the site, the production day and the generated time, along with this line: "Generated from the morning-plant-pulse run of <date>. Read-only, nothing written to any system." At the other end, the footer says where the figures live, with row counts, and carries the placement line. The footer also states how the two pages relate: "The full Operations page is separate; keep both."